Pull request #2575 in the GitHub repository `modelcontextprotocol/modelcontextprotocol` corresponds to a proposal that Kurtis Van Gent sponsored and also co-wrote. His co-authors were Jonathan Hefner, Mark Roth, Shaun Smith and Harvey Tuch. Their proposal, created on 2025-06-18, set out to make stateless operation the default in the Model Context Protocol (MCP), and it is known as SEP-2575, "Make MCP Stateless".